**I asked Claude Duet for two boxes and it ordered a different quantity from a store I didn't name. Where do I report that?**

Report it to Anthropic's Support team. They are the right contact when Claude Duet selected a different product, store, quantity, or option than you requested, or when Claude Duet itself did not work correctly. You can also tell Claude Duet what happened directly in the chat, and it will pass your report to the team. A cancellation or return of the order still goes through the store. This applies to purchases paid with Link, Stripe's digital wallet, in Claude Duet, a research preview for Pro and Max plans in the US with a US payment method.